An online tutoring app hands essay-feedback jobs to an autonomous agent. The developer has sketched three home-made channels: one for what the student types, one for what tools return, and one for progress notices. He wants to know how the platform thinks about this traffic before he names his classes.

Claude Managed Agents (beta) covers all three with a single concept, **events**. Events are the messages exchanged between your application and the agent, and they include user turns, tool results and status updates.

His sketch maps directly. The student's request is a user turn, the output of a tool is a tool result, and a notice about the agent's state is a status update. He can model them as kinds of event in the exchange between the app and the agent. Events are one of four core concepts, next to agent, environment and session.